**Q: How long does the end-to-end eval in the Claude Cookbook RAG notebook take? Worth running?**

The recorded run in the Claude Cookbook "Retrieval augmented generation" guide (July 2, 2024) covered 100 questions at roughly 4 to 6 seconds each, with Claude 3 Haiku generating answers and Claude 3.5 Sonnet judging them. It printed a running accuracy at checkpoints, like this one:

```
Processed 90/100 questions. Current Accuracy: 0.8000
```

The evaluations are meant to mirror a production evaluation system, so the guide warns that they can take a while. A full run may also hit rate limits, depending on your usage tier. If you are trying to conserve tokens, the guide suggests skipping the full end-to-end evaluation.